Before a board-game rules assistant launches, its developer wants to predict when it will be throttled. Every question reuses a cached rulebook, and his spreadsheet counts the whole rulebook against the per-minute input allowance each time, which predicts failure at a few dozen players.

The spreadsheet overcounts. The Claude API's default input tokens per minute (ITPM) limits count only uncached input tokens:

- `input_tokens`, the tokens after the last cache breakpoint, count toward ITPM.
- `cache_creation_input_tokens`, the tokens being written to the cache, count toward ITPM.
- `cache_read_input_tokens`, the tokens read from the cache, do not count.

So the rulebook counts when it is written to the cache, and not when later questions read it. ITPM usage is estimated at the beginning of each request, and the estimate is adjusted during the request to match the input tokens actually used.